The alert cleared before anyone opened a laptop: a weather-bulletin writer for farmers failed to obtain Claude API tokens briefly, then recovered untouched. The identity server's log showed that it had created a new signing key and begun using it at once.

This pattern is expected in Workload Identity Federation (WIF) when the issuer uses the `discovery` or `explicit_url` mode. In those modes Anthropic fetches the issuer's public key set (JWKS) and caches it. A JWT signed with a freshly published key might be checked against a cached copy lacking that key. Such exchanges can fail with a signature error for up to 1 minute, until the cache refreshes.

To avoid that window, the team publishes each new key in the JWKS at least 15 minutes before signing with it. Issuers in `inline` mode do not recover this way, because their keys never refresh automatically.